**`auth_success` and `auth_storage_failure` in Claude Code hooks**

`auth_success` is the `Notification` hook matcher that fires when authentication completes in Claude Code. Its counterpart, `auth_storage_failure`, covers a narrower case: a claude.ai sign-in from a terminal session completes, yet Claude Code is unable to save the new credentials to its credential storage. In that case `auth_storage_failure` fires in place of `auth_success`, so only one of the two appears. The `auth_storage_failure` matcher requires Claude Code v2.1.288 or later. A matcher is the hook field that picks the notification type.